A game studio's gateway serves a model as `claude-sonnet-latest`. Kenji, a tools programmer there, sees Claude Code warn that the name is unknown and that it is guessing the context size. He wants to supply the correct number and still have long conversations compact before they overflow.

His ID is unrecognized and has no `[1m]` in it, which is the simplest case for `CLAUDE_CODE_MAX_CONTEXT_TOKENS`. The variable takes effect with no companion setting, and proactive compaction carries on at the window he declares. Kenji sets it to the real size in tokens in the environment that starts Claude Code:

```bash
export CLAUDE_CODE_MAX_CONTEXT_TOKENS=400000
```

There is a version condition. For an ID such as `claude-sonnet-latest`, this behavior requires Claude Code v2.1.324 or later, so on an older install he should run `claude update`.